`/claude-api hillclimb` runs a cycle of analyze, apply and run against a fixed eval for an app built on the Claude API. The cycle rests on one assumption: every failing case is failing because of the artifact, meaning the part of the app being tuned. That holds while easy content gaps remain. After those gaps are filled, a growing share of the failures comes from the grader, the harness, the way the artifact is structured, or plain variance. A further round of content edits cannot move failures with those causes.